**Domain entries for git hosts behind the Agent Proxy**

A **Domain** entry in a Claude Tag bundle starts out **Read-only** and stays that way until you change its methods. This matters for git, because `git clone` needs `POST`. For runners behind Claude Code's self-hosted Agent Proxy (public beta) that don't use Anthropic-managed git, allow each git host that they clone from over HTTPS in a bundle that applies to their sessions. When you change the methods, allow only the ones that sessions need.